**Must use this value** is the option on the Claude for Government tenant **Config** page that locks a setting. When a tenant administrator chooses it for **Tenant usage keys** and saves, the setting is locked on for the tenant. Tenant usage keys (beta) then read every organization through the Analytics API, and no organization is excluded by what it saved on its own **Config** page.